A college freshman in an introductory economics course has added a government data tool to Claude, but he is staring at an empty prompt box with no idea what to ask first.

The listing for the USAFacts Government Data Connector suggests five prompts for people who are not sure where to start:

- What's the national debt, and how fast is it growing?
- How does unemployment in my state compare to the national rate?
- What's actually driving inflation right now... rent, groceries, or something else?
- Where does federal spending go, and which agencies spend the most?
- How is the population in my state changing?

He picks one and puts "use usafacts" at the start of the prompt, which is how the connector is used. The connector draws on government data organized and maintained by USAFacts.